Tax season is ending, and an accounting app has two seasonal setups to retire. Several long bookkeeping runs still depend on the first. The second was a trial that no run refers to. The cleanup script treats them alike.

In Claude Managed Agents (beta), such a setup is an environment and each run is a session. The two ways to retire an environment have different rules. Archiving makes the environment read-only while existing sessions continue. Deleting works only if no sessions reference the environment.

The first environment therefore gets archived, which lets the bookkeeping sessions carry on, and the second can be deleted. In the Anthropic Java SDK, with `busy` and `trial` as the two environment objects:

```java
// Read-only; existing sessions continue
client.beta().environments().archive(busy.id());

// Only if no sessions reference it
client.beta().environments().delete(trial.id());
```